**Q: I'm a postdoc, and the papers in my field often feel old by the time a journal prints them. Can Claude help me see new work earlier?**

Yes, through the bioRxiv connector. It gives Claude access to two preprint servers, bioRxiv and medRxiv, where scientists share unpublished manuscripts (preprints). Once it is connected, you can ask Claude to search for preprints, retrieve them and summarize them, which lets you track emerging research months before it reaches peer-reviewed publication. The integration relies on Claude's ability to use remote connectors. Bear in mind what early access means: the preprints have passed basic screening for plagiarism and non-scientific content, but they are not peer-reviewed.